Anyone planning to read the Activity Feed through the API on Claude Models on Google Cloud (Anthropic managed) should know that recording depends on a setting. Events that happen while the setting is off are never recorded, and there's no way to recover them later. To change it for the Anthropic organization that setup creates, open the Claude Console, go to `platform.claude.com/data-controls/compliance`, and use the **Compliance API** toggle.